"Where do I begin?" asks a developer whose translation service calls Claude on Amazon Bedrock. Her manager has asked her to find out how the company would get Enterprise Frontier Safeguards (EFS) or zero data retention (ZDR), and she has opened Anthropic's Verification Portal expecting to type in an AWS account ID.

For these two offerings on Amazon Bedrock, the standard linking steps in the portal are the wrong path. The link between the cloud account and the Anthropic organization is started from AWS. What she follows depends on the goal:

- **EFS:** the procedure titled "Enterprise Frontier Safeguards on Amazon Bedrock".
- **ZDR for her end customers:** the procedure titled "Set up ZDR for your end customers".
- **ZDR for the company's own use:** ask the Anthropic account team how to start.